**Using your own conversation ID on SDK spans**

An application that already tracks conversations under its own identifiers can have that value appear in `gen_ai.conversation.id` in place of the Claude Managed Agents thread ID. The Anthropic SDK does this through an option. In Go, it's `option.WithOpenTelemetryConversationID()`. C# spells it `ConversationId`, while TypeScript, Java and PHP use `conversationId`. The option's general name is `conversation_id`. Setting it also gives the attribute to SDK OpenTelemetry spans that have no thread and would otherwise lack it.